**Q: I assumed Claude should find out the grade and topic first, and only then load `k12-lesson-plan-creation`. Is that the intended order?**

No, the intended order is the reverse. The description of `k12-lesson-plan-creation`, a skill in Anthropic's anthropics/k12-teacher-skills repository, says: "Load this skill BEFORE asking the teacher any clarifying question about grade, subject, topic, standard, or timing."

This holds even when the teacher hasn't yet stated the grade, subject or topic. If a K-12 teacher asks only for a lesson plan and gives no other detail, the skill is meant to be loaded first, and any questions about grade level or class timing come afterward.